After a merger, DevOps engineer Kwame looks after code spread over several hosting services. One team works on GitLab, another on Bitbucket, and the acquired company uses Azure DevOps. He needs to know whether one code review plugin can serve all of them.

The Qodo Skills plugin supports four platforms: GitHub, GitLab, Bitbucket and Azure DevOps. All three of Kwame's hosts are on that list, and GitHub is covered as well.

Qodo Skills connects Claude Code to the Qodo platform. Its get-qodo-rules skill fetches a team's coding standards from the Qodo API, and its qodo-pr-resolver skill pulls Qodo review comments from open pull requests so that developers can fix them interactively or in batch mode.